**Claude Design on Team and Enterprise plans: questions for organization owners**

Claude Design builds clickable prototypes from a conversation, with each screen on an artboard. On Team and Enterprise plans, two of its controls belong to an owner of the organization.

*Our members say Claude Design isn't offered anywhere. What do I do?*
An owner turns it on under Organization settings > Artifacts.

*Who decides whether a design can go to someone outside the company?*
On Team and Enterprise plans, an owner of the organization decides whether members can share outside it. If someone can't open a link that a member shared, this decision is worth checking.

*What can a member do for a person who can't open the link?*
The member can use Export and send a file.

*Which files can be exported?*
- A single artboard, as PNG, PDF or HTML (.zip)
- The entire prototype as one HTML web page, through Share > Export
- One PDF that holds every artboard

A member who needs to show an outside contact the full set of screens can send the PDF of all artboards or the single web page. For one screen, the per-artboard export is enough.

*Can two teammates work on a design together?*
Yes, if both have edit access. People with edit access can use the canvas at the same time, and changes by one person appear to the others as they happen. Edits save as they are made, so there is no Save button.